**Checking whether a user altered Claude's edit (Python Agent SDK)**

A user may adjust a proposed file change before accepting it, and the Python Agent SDK records that in the boolean `userModified` of the `Edit` tool's output. The file's earlier contents are in `originalFile`, which can be None. Whether every occurrence was swapped appears in `replaceAll`. The path and the two strings come back as `filePath`, `oldString` and `newString`, in camelCase, unlike snake_case inputs such as `file_path`.

```python
# output is the Edit tool's output dict
if output["userModified"]:
    print(output["filePath"], output["newString"])
```